**Our on-call person went to investigate a failed Kubernetes upgrade of self-hosted Claude Managed Agents, and the migration log no longer exists. Are we stuck guessing at the cause?**

No. Run `helm upgrade` again and read the migration log while Helm waits. You can do that because the migration, the database schema change that precedes server startup, is safe to repeat.

Recovery from a failed upgrade has three parts: read the logs, fix what they point to, and start the new release once more.

One case needs a check first. If the earlier `helm upgrade` hung or timed out, the migration's Job keeps running after the timeout, and another attempt restarts any unfinished index build. Look at the Job's status before you rerun Helm in that situation.